Each morning the manager of an art supply webshop spends an hour hunting for trouble: paints nearly sold out, easels that nobody buys, orders gone wrong. Fixing thin product descriptions and planning the back-to-school push get postponed.

A developer can give her the merchant agent from Claude for commerce, an open-source blueprint meant to be forked and adapted. It presents a daily digest of what needs attention, including low stock, slow movers, and order exceptions. It improves listing content and fixes catalog data, working from material that the operator supplies. It drafts marketing campaigns with audiences, placements, and budget.

For the unsold easels, it can recommend a price change or promotion within the store's guardrails and show a margin preview. Each proposed write is staged and takes effect only after a person approves it outside the conversation.